`agents/<name>.md` is the file form of an agent in Claude Managed Agents, Anthropic's hosted agent service. Its YAML frontmatter carries `name`, `model`, `tools`, `mcp_servers` and `skills`, and the Markdown body beneath it is the system prompt. The companion file `environments/<name>.yaml` describes the environment, the sandbox configuration. Both are version-controlled definitions, and the `ant` CLI syncs them with `ant apply`. When an environment already exists and is being reused, no environment file is written, since applying one would create a second environment. The existing `env_...` ID goes wherever an environment is named.